**I'm wary of courses that leave me with notes and nothing else. If I work through Claude Academy's "AI Fluency for Scientists," do I come out with anything I can keep using?**

You build three working things over the course, which is in beta:

- **A workspace** in which Claude already knows your research, so you no longer have to explain it.
- **An agent** that looks for new papers in your field and sends you a report every week.
- **A five-task benchmark**, a small test drawn from your own work, that tells you whether a new model does that work better.

The benchmark is saved as a skill, so you can run it again at any time.